**Surviving a short overload while a Claude tool runs, in Java**

A brief API overload can end a loop while background work is still going, so a Java async tools loop raises its retries to 10 with `AnthropicOkHttpClient.builder().fromEnv().maxRetries(10).build()`. Async tools let the application answer a slow call on the Claude Messages API right away and send the outcome afterward. The early answer calls `.status(ToolResultBlockParam.Status.RUNNING)` on `ToolResultBlockParam.builder()`. Declaring the required wait tool with a 600-second limit takes `ToolUnion.ofWaitTool20261101(WaitTool20261101.builder().maxWaitSeconds(600L).build())`.